**Q: We raised `--hook-timeout` on our Claude Code self-hosted orchestrator because our `spawn-runner` hook, which starts runners, is slow. Are the usual 70 and 85 second shutdown numbers still fine?**

No, those two assume default settings. Recompute both:

* `--shutdown-drain-sec`, the time hooks get to finish after `SIGTERM`, should be at least `--hook-timeout` plus 10 seconds, so a hook that started right before the signal can still complete.
* Your supervisor's stop timeout (`terminationGracePeriodSeconds` or `TimeoutStopSec`) should be at least `--shutdown-drain-sec` plus 15 seconds.

A 120-second hook timeout therefore needs a drain of at least 130 seconds, and a 130-second drain needs a stop timeout of at least 145. At startup, the orchestrator logs the stop-timeout figure on the line containing `shutdown drain:`. The drain flag needs Claude Code v2.1.299 or later. Self-hosted environments are a public beta for Team and Enterprise plans.